**I want scheduled Field monitor runs to ask for something slightly different. Which text do I change: the agent's instructions?**

The request that opens a scheduled run is kept in the deployment file, under `initial_events`, separately from the standing instructions in `agent.md`. In this Claude Managed Agents quickstart, the list holds a single event of type `user.message`. Its `content` is a list with one `text` block:

```yaml
initial_events:
  - type: user.message
    content:
      - type: text
        text: |-
          Run your scan for the past 7 days and write this week's digest.
```

That last sentence is the kickoff prompt, so it is the line to edit. As shipped, it names the window but no topic. The agent's instructions expect a topic along with the lookback window, and this message is a natural place to state one.